`python:3.13-slim` is the image for the sample MCP server in the `docker-compose.yaml` of the MCP tunnels quickstart (Claude Platform, research preview). The other two images, for the proxy and cloudflared, are pinned by sha256 digest:

```yaml
image: us-docker.pkg.dev/anthropic-public-registry/images/mcp-proxy@sha256:d243d30642d39857a0579e465cb3b9bf3ae7c1141e83143bb6856777a31467a5
```

```yaml
image: cloudflare/cloudflared@sha256:0e56c13c7058fcef9c4f0e7d83372f82330548dbf8f8b366f3d8b506526d93b2
```

All volumes in the file end in `:ro`, meaning read-only, and all three services have `restart: unless-stopped`.